**Q: We have one project with spatial data and another with multiome data. Which extra packages does the Bio-Research plugin's scvi-tools setup call for in each case?**

The scvi-tools environment reference in Anthropic's Bio-Research plugin treats these as two separate installation options. For spatial analysis, it creates a Python 3.10 Conda environment named `scvi-spatial` and installs squidpy alongside scvi-tools and scanpy:

```bash
conda create -n scvi-spatial python=3.10
conda activate scvi-spatial

pip install scvi-tools scanpy squidpy
```

For multiome data, the option is MuData support, which means installing the `mudata` and `muon` packages together with scvi-tools:

```bash
pip install scvi-tools mudata muon
```